Reading a domain list by eye will not reveal every bad entry. Replace the first letter of `amazon.com` with a Cyrillic `а` and the result, `аmazon.com`, looks the same while being another domain. Lookalikes of this kind can get past the domain filters on Claude API web tools such as web search and web fetch. The defenses are to check current allow and block list entries for non-ASCII characters and to write entries in ASCII only. The technique is called a homograph attack.